**Possibly secret MCP server URLs and redacted errors**

A query string or a long random-looking path segment makes Claude Code regard an MCP server's URL as possibly secret. For that server, sign-in errors raised by the MCP SDK are redacted ahead of display or logging, so several different errors look alike. To tell whether one is the non-https token endpoint refusal, check the token endpoint. That cause is ruled out unless the endpoint uses `http://` somewhere other than `localhost`, `*.localhost`, `127.0.0.1`, or `::1`. You can recognize these messages by the redacted URL and the words `from the MCP SDK for`.